**Message threads (beta): what changes and what stays**

Message threads are a beta Claude Platform feature. What changes is transmission: while a thread lasts, the conversation is no longer resent on each turn, and time to first token drops. What stays is the cost, because the model continues to read the whole conversation. For that reason `cache_control`, which keeps prompt caching applied, belongs on every request made in a thread.